**Why HTTP 200 does not prove a test span arrived**

Getting status 200 back from a telemetry destination test in the Claude API says nothing by itself about delivery. A destination that rejects the test span, for instance with a 403, still leads to a 200 from the Test a Telemetry Destination endpoint, just as a destination that answers with 2xx does. The two cases are told apart inside the response body, where `result.type` is either `success` or `failure`.